Claude Code was used by a Revenue Operations (RevOps) engineer at Anthropic to create automated email systems, according to Anthropic. These systems pull first-party usage data from Databricks and generate personalized account alerts with charts and insights. Anthropic also says Claude Code enabled the rapid development of Slack notification systems that fire when customers create new Anthropic organizations, so sales teams stay informed in real time.